`mcpb sign` signs an MCPB bundle, a local MCP server packaged with its runtime, for distribution. It takes the path of the `.mcpb` file as its argument, and the build-mcpb skill in the mcp-server-dev plugin shows it with `dist/local-files.mcpb`. Installation is then a matter of dragging the `.mcpb` file onto Claude Desktop.

```bash
npx @anthropic-ai/mcpb sign dist/local-files.mcpb
```